**Receiving rate limit status as a Claude Code SDK consumer**

An application built on the SDK may want to follow rate limit utilization, learn when limits reset, or see overage information. Status updates covering those three things became available to SDK consumers on February 17, 2026, when Claude Code 2.1.45 shipped. The release delivered them through a pair of new types, `SDKRateLimitInfo` and `SDKRateLimitEvent`.